Drafting a timeline for an AI practice tool for sales reps, a program manager assumes the technical build will take most of the schedule. Impel's experience ran the other way. According to Anthropic's case study, Impel, which builds AI solutions for automotive dealers and OEMs, stood up its dealer roleplay agent with Claude in about 3 weeks. The agent plays a dealer so that reps can rehearse hard conversations. Aligning go-to-market leaders on the scenarios to practice and the rubrics for scoring them took 1 to 2 months. "Standing it up with Claude was the easy part," noted Britt DeJohn, Impel's SVP of Operations. At Impel, then, getting leaders to agree on scenarios and rubrics took longer than building the agent.